`anthropic-sdk-csharp` is the repository name of the Anthropic C# SDK, hosted on GitHub under `anthropics` at https://github.com/anthropics/anthropic-sdk-csharp. The installable package has a shorter name. On NuGet it is `Anthropic`, listed at https://www.nuget.org/packages/Anthropic, and that is the name the install command takes:

```bash
dotnet add package Anthropic
```

Both names refer to the same library, the official C# client for the Claude API.